**Q: Claude computer use always lives in the SDK's beta namespace, as far as I remember. Do I keep calling it there after switching to `computer_toolset_20260801`?**

That holds for the earlier tool versions, `computer_20251124` and `computer_20250124`, which are in beta and need a beta header. Once your code upgrades to the `computer_toolset_20260801` toolset, call the Messages API on the standard client and leave the beta namespace.

Remove the setting that passed the computer use beta header, too. Its name depends on the SDK language:

| SDK | Setting to remove |
| --- | --- |
| Most SDKs | `betas` |
| C#, Go | `Betas` |
| Java | `.addBeta()` |
| Rust | `.add_beta()` |

Make this edit together with the other migration changes, such as the new `tools` entry and the updated agent loop.